Building a Slack assistant directly on the Claude API means writing the code, hosting it, supplying an API key, keeping the Slack tokens, and programming in every tool and piece of memory the bot will have. A team that would rather not take on hosting, credential handling, customization, governance and billing can use the Slack app that Anthropic hosts, which is Claude Tag.